Ultrareview, the cloud review that `/code-review ultra` starts in Claude Code, has a scope of its own. It compares your current branch against the repository's default branch and also covers uncommitted and staged changes in the working tree. Files named like credentials or keys, such as `.env` and `*.tfvars` files, get separate handling: for uncommitted changes to them, Claude Code follows the rules for uploading a local repository to a cloud session. Passing a branch name changes the base of the comparison.